**How many nits and older bugs went unreported?**

Minor issues (🟡 Nit) and bugs that predate a pull request (🟣 Pre-existing) are posted less often when a later review starts automatically, for instance on a push to a GitHub pull request. To learn how many were withheld, read the summary that Claude Code Review puts in the review body and find the sentence that ends:

```text
found and not posted
```

A fresh `@claude review` comment produces a review that reports these kinds of findings.